**Q: I'm in-house counsel. My understanding is that matter workspaces are off by default for me in the litigation-legal `/claim-chart` skill. Is that so, and what changes if they're on?**

That's right. Disabled is the default for in-house users, and the skill then uses practice-level context. The setting is under `## Matter workspaces` in the practice-level CLAUDE.md. If workspaces are enabled and no matter is active, the skill (from anthropics/claude-for-legal) tells Claude to ask which matter the work is for. You either run the switch command or say `practice-level`:

```
/litigation-legal:matter-workspace switch <slug>
```

Claude is also told never to read another matter's files unless `Cross-matter context` is `on`.